A studio developer is building a virtual showroom in Unreal Engine and wants Zoom meetings to run inside it. She has installed the Zoom plugin for Claude, a partner-built plugin for planning, building and debugging Zoom integrations, and she wants to know where its material on her engine begins.

The plugin lives in the `partner-built/zoom-plugin` directory of Anthropic's `knowledge-work-plugins` GitHub repository. Its Meeting SDK skill contains a short reference file, `references/unreal.md`, described as a "Stable pointer for Unreal Meeting SDK wrapper questions." The wrapper is the Unreal version of Zoom's Meeting SDK. The pointer file names one place to start reading, `../unreal/SKILL.md`, a path relative to the `references` folder. From the repository root, the pointer and its target are:

```text
partner-built/zoom-plugin/skills/meeting-sdk/references/unreal.md
partner-built/zoom-plugin/skills/meeting-sdk/unreal/SKILL.md
```

She opens the second file first.